**Q: We keep our books in Zoho Books. I figure the revenue line in business-pulse is the same profit-and-loss figure a Xero user gets. True?**

No. The business-pulse skill in Anthropic's small-business plugin notes that Zoho Books has no P&L (profit and loss) endpoint, so for Zoho shops the revenue line is invoiced revenue, and the report says so. From Zoho Books, the skill reads bank balances, invoiced revenue and overdue invoices. From Xero, it reads cash position, receivables and the P&L trend. QuickBooks supplies cash balance, month-to-date revenue, outstanding receivables and overdue invoices.